Seven tools make up the set an AI assistant gets for reaching nonprofits on the Fundraise Up platform. Organizations and campaigns appear in three of the tool names: `get_organizations`, `get_campaigns` and `search_campaigns_by_intent`. The remaining four carry "donation_session" in their names: `create_donation_session`, `update_donation_session`, `confirm_donation_session` and `get_donation_session_status`. All seven belong to Fundraise Up for Donors, a plugin listed in the Claude marketplace.